Nightly scheduled jobs already tidy most storage at a company that makes a meeting-notes app on Claude Platform, so a new engineer starts adding one for the Amazon S3 bucket where encrypted Claude records arrive.

No such job is needed. The bucket is customer-owned storage for Enterprise Frontier Safeguards (EFS, in beta), and the records are Sealed Safety Data, which means prompts, responses, and model reasoning encrypted in Anthropic's format. On Claude Platform with Amazon S3, Anthropic deletes each object itself, and the customer doesn't set up any cleanup.

Deletion waits until everything in an object is past the retention period, which is up to 28 days after the request is sent. An object therefore remains while any of its contents is still inside that period. There is also an exception that the engineer should expect when browsing the bucket: old versions and some objects stay longer.